**We have a chat tool built on the V2 sessions in the TypeScript Agent SDK. What do we rewrite it to now that V2 is gone?**

Move it to the `query()` API and the session options that `query()` accepts. The V2 session API was removed in TypeScript Agent SDK 0.3.142, and its two main jobs map onto `query()` like this.

Where your tool held a conversation over several turns, hand `query()` an `AsyncIterable<SDKUserMessage>`, an asynchronous stream of user messages that feeds the conversation turn by turn. Where it picked up an earlier conversation, which V2 did through `unstable_v2_resumeSession`, set `options.resume` to continue the saved session.

A chat tool that both talks over many turns and reopens old conversations will use each of these in the matching place.